Rafael's automation for a construction software vendor logs only HTTP status numbers. One morning it shows a bare 403 from a request that was meant to retire a trusted identity provider, and the number alone gives him little to go on.

The request went to the Claude API's Archive Federation Issuer endpoint, `POST /v1/organizations/federation_issuers/{federation_issuer_id}/archive`, which archives a federation issuer (a registered external OIDC identity provider). Along with the general HTTP errors that any method can return, this endpoint has an error code of its own: `sandbox_egress_restricted`, sent with HTTP status 403.

The code appears in the response body as the value of `error.details.error_code`. Rafael should log that field next to the status, so that he can see whether a 403 is `sandbox_egress_restricted`. His error handling still has to cover the general HTTP errors.